**Code review: a client factory built on the Anthropic Java SDK**

The pull request declares `anthropic-java`, `anthropic-java-core` and `anthropic-java-client-okhttp` as dependencies and adds this factory for calling the Claude API:

```java
AnthropicClient client = AnthropicOkHttpClient.builder()
    .fromEnv()
    .proxy(new Proxy(Proxy.Type.HTTP, new InetSocketAddress("proxy.example.com", 8080)))
    .responseValidation(true)
    .build();
```

**Dependencies.** Listing all three artifacts is redundant. `anthropic-java` holds no logic and simply depends on the other two and exposes their APIs. The three-way layout exists so that the default HTTP client can be swapped out without unneeded dependencies. `anthropic-java-core` is free of OkHttp and supplies `AnthropicClient`, `AnthropicClientAsync` and their implementations, all usable with any HTTP client. `anthropic-java-client-okhttp` brings in OkHttp and supplies `AnthropicOkHttpClient` and `AnthropicOkHttpClientAsync`. This factory uses the stock OkHttp client, so `anthropic-java` alone covers it.

**Proxy source.** Please check how the service is launched. The client picks up JVM proxy settings such as `-Dhttps.proxyHost` by default, so the `proxy()` call may be unnecessary. If we want the address in code, a `Proxy` with hostname and port, as written, is correct.

**Proxy type.** No change is needed here. HTTPS requests travel over `Proxy.Type.HTTP` as well.

**Proxy password.** The description says that this proxy asks for a password. The builder then needs a `proxyAuthenticator()` call alongside `proxy()`, and it is missing.

**Validation scope.** Setting `responseValidation(true)` on the client builder makes type checking of responses the default for all method calls. If only one call needs it, move the setting to that request:

```java
client.messages().create(params, RequestOptions.builder().responseValidation(true).build());
```